**I'm building a chat window on Claude Managed Agents and want the agent's reply to appear bit by bit, like someone typing. Which setting does that on a thread stream?**

Set the `event_deltas[]` query parameter to `agent.message` when you call the beta Stream Session Thread Events endpoint, `GET /v1/sessions/{session_id}/threads/{thread_id}/stream`. The connection then streams `content_delta` fragments of the agent's message while that message is being produced, ahead of the finished event.

Two cautions apply to the chat window. The fragments are best-effort, so rely on the final `agent.message` event for the complete content. Also, a model request cut short by an error or interrupt yields no final event, and its terminal `span.model_request_end` closes the preview.